Changing an existing federation rule in the Claude API is done with **POST**, sent to the same path from which **GET** reads that rule. The path ends in the rule's ID. An OAuth access token scoped to `org:admin` must be used for the read and for the change alike, as an Admin API key works for neither. The operations are called Update Federation Rule and Get Federation Rule:

```
POST /v1/organizations/federation_rules/{federation_rule_id}
GET /v1/organizations/federation_rules/{federation_rule_id}
```